`requestMediaDevices` is the Zoom Probe SDK call named in the symptom for "No media devices detected": it returns empty sets for the microphone, camera or speaker. For that case, the troubleshooting guide in the Zoom plugin (partner-built, in Anthropic's knowledge-work-plugins repository) includes two checks on settings and policy. One is whether OS-level privacy settings allow the browser to access devices. The other is whether browser enterprise policies are blocking media device enumeration, meaning the listing of available devices.